**Q: We haven't picked between Flutter and React Native for our custom mobile video sessions. My understanding is that the Zoom plugin has a Video SDK skill for either one. True?**

True. The `zoom-general` skill in the partner-built Zoom plugin, found in Anthropic's knowledge-work-plugins repository, lists a use case for each framework. Flutter Video Sessions needs `zoom-video-sdk-flutter` plus `zoom-oauth`, and React Native Video Sessions needs `zoom-video-sdk-react-native` plus `zoom-oauth`. Both are for building custom mobile video sessions. Embedding Zoom meetings in a React Native app is a different use case, which pairs `zoom-oauth` with `zoom-meeting-sdk-react-native`.